**`session.thread_status_terminated` and subagent calls that should not start**

`session.thread_status_terminated` is worth tracking in a Claude Managed Agents client with async tools, because a call whose thread has terminated should not be started. Neither should one that already has a result. When the server closes a subagent's call, a copy of the error result usually reaches the primary thread's stream, sometimes ahead of the call's own event. A close does not stop your code, so look for a result before every irreversible step. A self-hosted worker can still run a closed call, so the close does not prevent the action there.